Kwame runs customer success for a payroll software vendor. Comments from clients pile up faster than he can read them, and the product team keeps asking which requests recur and which planned tasks they relate to.

Craft.io, the product management platform where his company stores those comments, has an integration for Claude with a feedback triage capability. According to the Craft.io listing in the Claude marketplace, the capability submits, updates and analyzes customer feedback for three ends: surfacing feature requests, clustering themes and connecting insights directly to work items. For Kwame, clustering themes addresses the question of what recurs, and the connection to work items addresses the question of which planned tasks a comment relates to. Submitting and updating are covered as well, so a new client comment or a correction to an old one belongs to the same capability.